After an admin cancelled the old signer for a coffee roaster's wholesale-pricing tool, the developer marked the job done. The retired signer's key still sits in both Kubernetes clusters.

On a Helm install of a Claude Enterprise MCP tunnel where you supplied your own certificate authority (CA) and its key, one step comes after the Owner revokes the old CA. In each cluster, delete the old CA's Secret. Its name is the one you recorded from `certificates.caSecret` before setting that value to the new Secret's name.

Two Secrets stay in place:

- `mcp-tunnel`
- whichever Secret `certificates.caSecret` names now

For the roaster, that means repeating the deletion in both clusters, working from the recorded name. Any unused new Secret left by a repeated step is deleted at the same time.